A support engineer gets reports that his company's Zoom camera overlay sometimes fails to appear right after launch. The app draws immediately after starting.

This matches a race condition in Camera Mode of the Zoom Apps SDK Layers API. Camera Mode uses CEF (Chromium Embedded Framework), which takes time to initialize, so draw calls may fail if they are made too early. The Layers API reference in the Zoom plugin's zoom-apps-sdk skill (anthropics/knowledge-work-plugins) gives as the best approach drawing inside a listener for `onRenderedAppOpened`, the event that fires when the rendering context is ready:

```javascript
zoomSdk.addEventListener('onRenderedAppOpened', async () => {
  await zoomSdk.drawWebView({ x: 0, y: 0, width: 1280, height: 720, zIndex: 2 });
});
```

An alternative is to check the running context and draw once it equals `'inCamera'`:

```javascript
const { runningContext } = await zoomSdk.getRunningContext();
if (runningContext === 'inCamera') {
  // CEF is ready, safe to draw
}
```